A to-do generator at a film post-production house opens a task for every Claude security item that lacks a passing grade. One task, about the domains allowed for invitations, keeps coming back, and no one can find a target value to aim for.

No target exists. Security posture, the claude.ai page that compares an organization's settings with Anthropic's recommendations, classes `allowed_invite_domains` as an information-only control. Such a control has no recommended value, so nothing decides a pass or a fail; it is reported and not rated.

Its result is Descriptive (`descriptive`), and it stays unrated even when a person attests to it. The generator should stop treating that value from the Compliance API as unfinished work. The developer should also know that `descriptive` covers controls that do not apply or could not be read.